Some states limit what an employee can release or require specific wording in a waiver. Federal or state law may also restrict non-disclosure and non-disparagement clauses that relate to sexual harassment, discrimination or other protected categories, and separation agreements face rules on activity protected by the NLRA. Deciding whether any of these three limits applies to a given release is part of Step 4, severance and release, in `/termination-review`, a skill of the employment-legal plugin in Anthropic's claude-for-legal repository.